**Q: Worried about clutter. Will `/claude-api latency-optimize` leave experimental settings in my app or hop between git branches while it tests things?**

It's built to avoid both. A setting that is only being measured is kept in a test runner or behind a flag. So if it's timing a different limit for your Claude API calls, that value lives in the test runner or sits behind a flag while the measurement runs.

On the git side, it doesn't commit or switch branches without asking you first. Asking it to make your app faster lets it edit the working tree, but that request doesn't stretch to a commit or a branch switch.